**A teammate told me the Cloudinary connector for Claude is read-only, just a way to look at what's already in our media library. Is that right?**

No, it does more than viewing. According to its listing in the Claude marketplace, the Cloudinary MCP servers enable users to upload, manage, transform, and analyze their media assets. The tool list is consistent with that description: alongside listing tools such as `list-images` and `list-videos`, it names `upload-asset`, `asset-update`, `delete-asset`, `create-folder` and `move-folder`. Those four verbs (upload, manage, transform and analyze) are the listing's own summary of what the servers are for.